A dashboard tracking cache and thinking tokens per Claude API call can take both figures straight from the response. The Create a Message reference, which also lays out response fields, stop reasons and streaming event types, places these counts in one spot. Both the cache token counts and the thinking token counts are found in the response's `usage` object.